# The Zoom Commerce API Reference in the Zoom Plugin

The GitHub repository anthropics/knowledge-work-plugins contains a partner-built Zoom plugin, a Claude plugin for planning, building and debugging Zoom integrations. Among its files is `skills/rest-api/references/commerce.md`, which describes itself as the authoritative endpoint inventory for Commerce. The file mirrors the official Zoom API Hub OpenAPI document for the product area, published at https://developers.zoom.us/api-hub/commerce/methods/endpoints.json. Its endpoint methods and paths are generated from that document's `paths` object.

All Commerce calls share the base URL `https://api.zoom.us/v2`, and every endpoint path begins with `/commerce/`. The reference counts 33 endpoint operations, spread over 31 path templates and grouped under 8 tags:

| Tag | Operations |
|---|---|
| Account Management | 4 |
| Billing | 3 |
| Deal Registration | 5 |
| Order | 4 |
| Platform | 3 |
| Product Catalog | 3 |
| Quote | 6 |
| Subscription | 5 |

Two notes govern how the file should be used. The first concerns scopes. According to the reference, scope names are defined per operation and frequently use granular scope names, so a developer should check the API Hub operation page for the exact scopes before implementation.

The second note divides the work between two parts of the plugin's rest-api skill. The Commerce reference is meant for endpoint discovery and inventory. The `../examples/` folder is meant for orchestration patterns and should not be treated as the canonical source of path names.